**An allowlist for a model dropdown**

Users of a no-code agent builder choose a model and can tick "keep replying during long tasks". The developer wants the checkbox greyed out for models that don't support it.

In Claude Managed Agents, that checkbox maps to async tools, which let the agent keep working and respond while its tool calls run. The feature is in beta (header `managed-agents-2026-04-01`) on select models:

```text
claude-fable-5-2   claude-mythos-5-2
claude-fable-5-1   claude-mythos-5-1
claude-fable-5     claude-mythos-5
claude-opus-5-6    claude-opus-5-5
claude-opus-5      claude-opus-4-8
claude-sonnet-5-6  claude-sonnet-5-5
claude-sonnet-5    claude-haiku-5-5
```

All fourteen are listed for the Claude API and for Claude Models on Google Cloud (Anthropic managed). Claude Platform on AWS does not list Claude Mythos 5.2, Claude Mythos 5.1 or Claude Mythos 5, so the builder's allowlist for AWS customers drops those three and keeps the other eleven.